At a logistics firm, a software architect oversees three teams that all call the same Qdrant vector search service. The data scientists write Python, the web developers write TypeScript, and an older internal system is built on Java. Before recommending a plugin to everyone, she asks whether it serves only one of these languages.

The Qdrant Skills plugin, made by Qdrant and listed in the Claude plugin marketplace, includes agent skills for SDK usage, meaning work with the software development kits through which code talks to Qdrant. According to its listing, that coverage spans six languages and platforms: Python, TypeScript, Rust, Go, .NET and Java.

All three of her teams' languages are among the six, so she can point each team to the same plugin at claude.com/marketplace/plugins/qdrant-skills. A future service written in Rust, Go or .NET would also fall within the listed coverage.